**Q: New clinic student here. I got a memo made with `/semester-handoff`, and I gather I'm supposed to verify the deadline table myself instead of just trusting it. Is that right?**

That's right. The memo template in the `/semester-handoff` skill of Anthropic's legal-clinic plugin says the incoming student's first job is to confirm that the pending deadlines are accurate and owned. The deadlines are pulled from the clinic's `deadlines.yaml` file into a four-column table:

```markdown
| Due | Type | Description | Notes |
|---|---|---|---|
| [date] | [type] | [one-line] | [if tight: "URGENT — due within [N] days of semester start"] |
```

Check the Notes column for tight deadlines, which carry the marking "URGENT — due within [N] days of semester start".